Blocking uploads by Microsoft Purview sensitivity label in Claude Enterprise Inference hooks involves three pieces of work. The AI security server, which returns allow or deny verdicts, needs a rule that looks at the label answer in every file frame it receives; that answer is in `file.sensitivity_labels.type`. The rule needs testing with the organization's own labeled files before anyone depends on it. And file checks, which are in beta, have to be switched on by following the setup step named **Turn on file checks (beta)**.